A 400 error can follow when your application shortens an old tool result and resends the conversation to Claude Opus 5.5, Claude Sonnet 5.5, Claude Haiku 5.5 or Claude Fable 5.2. These models have preserved thinking: once an earlier turn is edited, the thinking blocks after it are no longer valid. Pruning tool results in your own code is therefore off the table for them. To shrink history, rely on a Claude API feature that is not treated as a tool result rewrite, namely server-side compaction; server-side context editing shares that property.